Anthropic's on-demand webinar "Claude Code for Data Engineering" lists triage design among the things viewers will learn. It teaches how to design a Claude-powered triage workflow, a process for sorting through incoming problems to see what needs attention. The workflow aggregates operational signals, filters out noise and makes the action items clear. The wider session covers how Anthropic's data engineering team hands much of its reactive work to Claude.